Two friends have just opened a bicycle repair shop, and their books are empty. They need accounts, a record of the bank account, entries for the workshop equipment and some way to keep things sorted. One of them checks whether stub, the accounting plugin in the Claude marketplace on claude.com, can set such things up from scratch.

Its listing names six creation tools, each beginning with `create_`:

```
create_account
create_asset
create_bank_account
create_folder
create_income_expenses_bulk
create_tag
```

Going by the names, these cover accounts, assets, bank accounts, folders, tags, and income and expenses in bulk. The list matches the wider claim that stub's listing makes: any accounting operation can be done via MCP, and whatever is possible in the stub application is possible by AI.